Mei, a data engineer at a retailer, is designing a warehouse table to hold her organization's Claude spending caps. She needs to know which columns to create, which one makes a good key, and how to tell when a row last changed.

The Claude API's List Spend Limits endpoint, `GET /v1/organizations/spend_limits`, returns spend limit objects in its `data` array. Each object has these fields:

- `type`, always `spend_limit`
- `id`, a unique tagged ID of the form `spl_...`
- `amount`, `auto_raise`, `currency`, `is_enabled`, `period` and `scope`
- `created_at`, the RFC 3339 datetime of creation
- `updated_at`, the RFC 3339 datetime of the last modification

The unique `id` suits her key, and `updated_at` tells her when a limit was last modified. The endpoint is in beta and needs `spend-limit-reads-2026-09-26` in the `anthropic-beta` header; Claude Console organizations also need early access from their Anthropic account team.